# The Seven-Tier Access Ladder in Claude for Manufacturing

Claude for Manufacturing is an Anthropic plugin in the GitHub repository anthropics/claude-plugins-official. Its custom-connector skill handles the question of how to reach a plant's system, and it answers with a ranked list of seven access paths called the access ladder. Three of the rungs involve MCP (Model Context Protocol) servers, which expose a system's data to Claude. From the top, the tiers are:

1. A vendor-native or hosted MCP that already exists
2. A community or third-party MCP
3. A documented API with a scoped custom MCP wrapper
4. A read-only database view or replica
5. A Zapier or iPaaS (integration platform) bridge
6. Screen-level automation, known as RPA
7. A scheduled export contract

The skill instructs Claude to work down this list in order and stop at the highest rung that works. Claude must then tell the customer what they gave up by not being one rung higher, and it may never skip a rung without saying why. The skill's own illustration of the error is that "we built a custom API wrapper" is the wrong answer when a vendor MCP existed and nobody looked.

That warning reflects how the skill describes Tier 1: the most common good outcome and also the one most likely to be missed, since several manufacturing vendors have shipped MCP servers quietly, without announcing them where a customer would see. Landing there carries no repercussion. The customer forgoes only what the vendor's MCP does not expose, and that gap should be named explicitly rather than discovered later.

One crossover is deliberate. Bulk or historical data skips Tiers 5 and 6 and goes straight to Tier 7, because pulling three months of production history through Zapier is slow, expensive and pointless when a nightly CSV does it properly. Tier 5 serves events, and Tier 7 serves volume.